**How to move Claude's Microsoft 365 connector to a personal account**

Claude connects to one Microsoft account at a time. On Free, Pro, Max, and Ultra plans, that can be a work or school account or a personal one, such as Outlook.com, Hotmail, Live, or MSN. Switching between the two types means disconnecting and connecting again. Team and Enterprise plans aren't shown the personal option.

**Switch**

1. Find Microsoft 365 in your connected services and disconnect the current account.
2. In Claude on the web, find Microsoft 365 in the list and click "Connect."
3. Choose "Personal account" and sign in when prompted.

**Set the tools**

Click "Microsoft 365" and review Tool permissions, where each tool can be toggled on or off separately. You might, for example, turn off email access and keep document search running.

Write tools let Claude draft and send email, manage calendar events, and create or update files, and they are included with a personal account. If you don't see them, check that they are on under Tool permissions.

**Try it**

Ask a question that depends on your Microsoft 365 data. Claude works out which tools are needed and fetches the relevant content. "Draft a reply to the latest email from the vendor, but don't send it" is a request that a personal account supports.

Some prompts that worked before will stop working after the switch. "What discussions happened in the Teams channel about the marketing campaign?" names Teams, and prompts naming Teams or SharePoint need a work or school account. To use those again, disconnect the personal account and reconnect the work or school one.